Sofia maintains two projects that stream replies from Claude. She copies her dropped-connection handling from the newer project into the older one and is unsure whether the line `import httpx2` belongs there.

The answer depends on the version of the Anthropic Python SDK in each project. The `httpx2` library installs with version 1.0 and later of the SDK. Earlier versions use `httpx` instead.

The library matters for streaming from the Messages API because a dropped connection raises `httpx2.TransportError`. On version 1.0 or later, code that streams inside a `try` block imports `httpx2` and catches that error alongside `anthropic.APIError`:

```python
except (anthropic.APIError, httpx2.TransportError) as error:
    print(f"\n[interrupted: {error}]")
```

If Sofia's older project runs an SDK version before 1.0, the library it works with is `httpx`, so she checks the installed SDK version before reusing the code.